**Letting a support bot act and fetch live information**

A support chatbot that holds only static policy text can describe car insurance coverage, but a personalized quote needs an action or a dynamic lookup. A developer who wants that behavior from a chatbot on the Claude API should first write down every external tool or API the prompt is meant to use. For Anthropic's Python insurance example on `claude-opus-5-6`, that list has one entry, a quote calculator. The feature that lets Claude request such actions from the application is called client-side tool use.